**`session.thread_created` in Claude Managed Agents**

`session.thread_created` announces a new thread in a Claude Managed Agents session. It fires in three cases: a subagent thread was spawned in a multiagent session, an advisor consultation started, or a workflow run created a thread. An advisor consultation has the thread name `anthropic.advisor`. The field `workflow_run_id` holds the run's id when a workflow run created the thread, and it is `null` on any other thread.